"Respond with ONLY a JSON object" is one of two format instructions in Anthropic's batch content moderation prompt for the Claude API. The other, listed among the prompt's closing notes, is "Do not include markdown formatting or code fences in your response." Together they request a reply that consists of JSON and nothing else. The Python example then hands the reply's text directly to `json.loads`:

```python
text_block = next(block for block in response.content if block.type == "text")
assessment = json.loads(text_block.text)
```